**Q: Quick check: the `code-quality` example in create-cowork-plugin reaches GitHub over HTTP through `.mcp.json`, correct?**

Correct. The `code-quality` template of the create-cowork-plugin skill, in Anthropic's knowledge-work-plugins repository, keeps a `.mcp.json` file at the plugin root for its external service integration. The file has an `mcpServers` object that contains one entry, named `github`. That entry sets two fields: `"type": "http"` and `"url": "https://api.githubcopilot.com/mcp/"`. Here is the whole file:

```json
{
  "mcpServers": {
    "github": {
      "type": "http",
      "url": "https://api.githubcopilot.com/mcp/"
    }
  }
}
```

In the sample plugin, this connection sits alongside the three skills `coding-standards`, `review-changes` and `fix-lint`.